After sending a user's answer to a paused translation job, Bertrand's MCP client gets a nearly empty reply with no status and no translated text. He suspects that the answer was lost or that the job ended.

That reply is the normal acknowledgement. In the example flow of SEP-2663, the Model Context Protocol (MCP) Tasks Extension proposal (created 2026-04-27, status Final), a client answers a task's question with `tasks/update`, and the server acknowledges with only this:

```json
{
  "jsonrpc": "2.0",
  "id": 6,
  "result": {
    "resultType": "complete"
  }
}
```

The server then processes the input asynchronously and moves the task, the handle that represents the running tool call, back into the `working` status. The client sees that status on a later `tasks/get` poll, so Bertrand should resume polling after the acknowledgement. SEP-2663 does not reflect protocol changes made after it became Final; the current MCP specification does.